A web developer shows contract summaries from Claude in a dashboard panel. The panel has room for the summary only, and he does not want a chatty opening line introducing the answer.

A short prompt instruction addresses this: "do not preamble". A preamble is the conversational opening that comes before the real answer. The Claude Cookbook guide "Summarization with Claude" says the instruction can often be a good way to constrain output to just the desired answer. It is particularly important when the prompt contains no other instructions. The guide includes it in a prompt sent to `claude-sonnet-5-5` with the Anthropic Python SDK, and his version can look like this, with `text` holding the contract:

```python
prompt = f"""Summarize the following text in bullet points. Focus on the main ideas and key details:
{text}
Do not preamble. Wrap your entire summary in <summary></summary> tags.
"""
```